A startup founder needs to advertise her first operations role and has been staring at an empty document for an hour. If her company is a client of Braintrust, an AI-powered recruiting platform, there is a feature for this task. Braintrust's Job Description Generator is a Claude-powered assistant that helps clients quickly create compelling job postings, with the aim of increasing the number of qualified applicants. Anthropic's case study of Braintrust lists it among the key features where the company integrated Claude, alongside the AI Recruiter that conducts screening interviews. The same case study reports that 50% of clients were using the generator and that those jobs got 25% more applicants, which Chief Product Officer Elena Luneva credited to richer descriptions.